Claude Code cloud scheduled tasks are one kind of task that users can create in the scheduled task form. A user creates one, for example, by adding a repository, a GitHub event trigger or an API trigger. The kind matters to Claude Enterprise organizations that use the Compliance API: the remote session list does not return most runs of these tasks, although it can return a run that belongs to a project in the new projects experience.